How you obtain self-hosted Claude Managed Agents depends on whether your organization has been granted access yet. If a Claude Console organization that you belong to already has it, sign in to the Claude Console and switch over to that organization. If not, the route is a request to your Anthropic account team, who handle access to the product and to the release archive download that a Kubernetes deployment starts from.